`/ip-legal:infringement-triage` is the command that runs the infringement-triage skill in the ip-legal plugin of Anthropic's claude-for-legal repository. The user follows the command with a description of the facts and of which intellectual property right is at issue, as in this trademark example:

```
/ip-legal:infringement-triage "competitor launched a tool called APEXSEED in class 9 — we have APEXLEAF registered in class 9; likely confusion?"
```

The argument is optional. Given nothing after the command, the skill asks which right is involved and requests the facts.